# Rollout checklist: connecting computers to Claude Code cloud sessions on the Team plan

A connected computer lets a Claude Code cloud session use local tools and files through Claude Desktop while the session itself stays in the cloud. Members who want the session to run on their own machine and be reachable from other devices need Remote Control instead. Connecting works in sessions a member starts personally, outside a project.

## For an Owner

- [ ] Open **Organization settings > Claude Code** at claude.ai/admin-settings/claude-code.
- [ ] Turn on the **Remote Control** toggle.
- [ ] Turn on the **Remote tool calling** toggle. Both toggles are required.

## For each member

- [ ] Install Claude Desktop v19.28495.0 or later. The Team plan requirement covers macOS or Linux.
- [ ] Go to **Settings > Code** or **Settings > Claude Code** and find the **Remote Control** group.
- [ ] In the **Use Remote Control from your phone and other devices** dropdown, choose **Continue and start new sessions** or **Only start new sessions**.
- [ ] Switch on **Let cloud sessions use this computer**, found under **Cloud sessions on this computer**, and select **Allow**.
- [ ] Look through the **Folders** list, and use **Add folder** if the folder Claude should work in is absent.
- [ ] Add deny rules to `~/.claude/settings.json` on the computer to limit what Claude can do there.
- [ ] Turn on the sandbox for shell commands, which applies on macOS or Linux.

## Windows differences

Connecting an x64 Windows computer is rolling out gradually for Pro, Max, and Ultra plans, with Claude Desktop v19.28495.0 or later. Commands there run without a sandbox, and when Claude can't use the computer, a line under **Folders** gives the reason.